# Building messages when `MessageParam` is a union

`MessageParam` is the SDK type for one message in a Claude Messages API request. Earlier SDK versions used a single type for every role. The major versions that send API version `2026-10-21` define `UserMessageParam`, `AssistantMessageParam`, and `SystemMessageParam`, and make `MessageParam` their union. `BetaMessageParam` follows the same pattern. In C#, Go, and Java, the role now comes from the type or factory method you pick.

The C# SDK v13 dropped the `Role` enums from `Anthropic.Models.Messages` and `Anthropic.Models.Beta.Messages`. Construct the role's class, which converts to the union implicitly:

```csharp
Messages = [new UserMessageParam { Content = "Hello, Claude" }],
```

The shorter `new UserMessageParam("Hello, Claude")` is also valid.

Go SDK v2 models the union as three pointer fields. `OfUser` holds a `*UserMessageParam`, `OfAssistant` an `*AssistantMessageParam`, and `OfSystem` a `*SystemMessageParam`. A literal omits `Role`, as every type marshals its own:

```go
anthropic.MessageParam{OfAssistant: &anthropic.AssistantMessageParam{
	Content: blocks,
}}
```

Java SDK v3 removed `MessageParam.builder()` and `toBuilder()` in favor of the factories `ofUser`, `ofAssistant`, and `ofSystem`:

```java
MessageParam message = MessageParam.ofUser("Hello, Claude");
```

Java calls that stay as they were include `addUserMessage`, `addAssistantMessage`, and `addSystemMessage` given a `String`, `addMessage` given a `Message` or `MessageParam`, and `Message.toParam()`.

In the TypeScript SDK v1, literals such as `{ role: "user", content: "Hello, Claude" }` still type-check. The break shows up in inheritance: an interface can't extend a union, and a class can't implement one. Either name a single role's type or write an alias:

```typescript
type StoredMessage = Anthropic.MessageParam & { id: string };
```